**Delete a Claude Tag bundle or just unassign it? Does either one touch channel history?**

Neither touches it. A bundle belongs to your Claude organization and is bound to the places listed under its **Where it applies** list. When an Owner or a Claude Tag admin removes a place from that list, only the binding to that place is removed. Deleting the bundle goes further and deletes its credentials everywhere it applied.

In both cases memory, routines, and transcripts are unaffected, and Claude keeps responding in Slack, just without that access. Remove a place when one channel or workspace should lose the access, and delete the bundle when its credentials should go everywhere.